Forty practice runs, and every click sits up and to the left of its button: that is what a veterinary clinic's developer sees when Claude works the appointment calendar through the computer use tool, which gives Claude screenshots plus mouse and keyboard control.

A steady drift in one direction usually points to missing scaling. Claude gives coordinates in the pixel space of the screenshots it receives. If the application shrinks captures before sending them and then clicks the raw numbers on a display of another size, each click is displaced. Multiply every coordinate by the ratio of screen size to screenshot size first. In Python, where `scale` is the shrink factor used at capture time:

```python
def execute_click(x, y):
    screen_x = x / scale
    screen_y = y / scale
    perform_click(screen_x, screen_y)
```

On macOS Retina displays, also account for the 2x device pixel ratio.